**Building a repository hyperlink without Bash in Claude Code's status line**

If your Claude Code status line script is written in Node.js or Python, you can still show the repository name as a clickable link in the bar at the bottom of the interface. In Node.js, place the URL and label between hexadecimal escapes:

```javascript
const link = `\x1b]8;;${remote}\x07${repoName}\x1b]8;;\x07`;
```

The Python equivalent spells the same characters differently:

```python
link = f"\033]8;;{remote}\a{repo_name}\033]8;;\a"
```

Each string opens with the URL, follows with the text to display, and closes the link. The format they both produce is the OSC 8 escape code.